**Worked example: changing the config of a Terraform-deployed Claude apps gateway on AWS**

Suppose a team runs Claude apps gateway on ECS Fargate using the Terraform example from the anthropics/claude-code repository, and an engineer edits `gateway.yaml`, the gateway's config file. The edit has to reach the tasks through a new image, because the config is baked into the image at build time. That design, together with the fact that `public_url` is an internal hostname chosen up front under an ACM certificate the operator already holds, is why the AWS example skips the placeholder first pass found in the GCP example.

The engineer cannot push over the existing tag. The `claude-gateway` ECR repository enforces immutable tags, so the rebuild needs a new one. The companion script `setup.sh` solves this with the pattern `<version>-cfg<sha8-of-gateway.yaml>`.

Before building, the engineer confirms that the `aws/` directory holds the three files the Dockerfile copies relative to the build context: `claude`, `gateway.yaml` and `rds-global-bundle.pem`. The first is the prebuilt linux-x64 Claude Code release binary, which includes the `gateway` subcommand; the `DIST_URL`/`DIST_SHA256` path in `setup.sh` downloads it with checksum verification.

From `terraform/`, the engineer logs in to ECR, builds with `..` as context, and pushes, with the new tag in place of `<version>`:

```bash
aws ecr get-login-password --region us-east-1 \
 | docker login --username AWS --password-stdin <account-id>.dkr.ecr.us-east-1.amazonaws.com
docker build --platform=linux/amd64 --provenance=false \
  -f ../Dockerfile --build-arg CLAUDE_BINARY=claude --build-arg GATEWAY_CONFIG=gateway.yaml \
  -t <account-id>.dkr.ecr.us-east-1.amazonaws.com/claude-gateway:<version> ..
docker push <account-id>.dkr.ecr.us-east-1.amazonaws.com/claude-gateway:<version>
```

The last steps are bumping `image_tag` in `terraform.tfvars` to the new tag and running `terraform apply`.